`mongodb_on_cma/self_hosted_sandbox/` in the anthropics/claude-cookbooks repository holds the image that used to be `docker/` in the old Claude Managed Agents self-hosted sandboxes directory. That image bundled `pymongo` for the MongoDB Atlas cookbook, so it stayed in claude-cookbooks and now sits next to the rest of that notebook's support code. The `docker/` directory in the claude-quickstarts self-hosted sandboxes is a general-purpose version that leaves `pymongo` out.